**The Claude API response now has a block of type `compaction` in it. My UI has no use for it. Can I filter it out?**

Hide it from the display if you like, but keep it in the history you send. That block comes from compaction, the beta feature (Fable / Mythos 5/5.1/5.2, Opus 4.6+, Sonnet 4.6+) that summarizes earlier context server-side when input tokens reach the trigger, 150K by default. The `compaction` block must be passed back on subsequent requests.

In the TypeScript SDK, append the assistant turn with its full content:

```typescript
messages.push({ role: "assistant", content: response.content });
```

Pushing only the extracted reply text would drop the block. Pull the text out separately for your UI, and leave `response.content` intact in `messages`.